PR Steward has a ceiling on repositories: you can turn it on in up to 256 of them. PR Steward is the Claude feature that pushes commits to GitHub pull requests to address review feedback and attempts to fix failing checks and resolve merge conflicts. It is turned on for the Claude organization first and then for each repository separately, under **Organization settings > Claude Ship**, by someone with an Owner role or the Claude Ship Admin permission.